# What to keep and until when: MCP tunnel CA replacement

Replacing the certificate authority (CA) of a Claude Enterprise MCP tunnel leaves you holding several items, each with its own release point. An Owner here means an Owner or Primary Owner working on the tunnel's page under **Organization settings > Tunnels** in claude.ai.

| Item | Procedure | Hold until | Then |
| --- | --- | --- | --- |
| Old CA fingerprint | Both | The old CA is revoked | It tells the Owner which entry under **Certificates** to revoke |
| Old CA | Both | The tool-call test passes | An Owner revokes it |
| Setup token | CA created by setup | The tool-call test passes | An Owner revokes it under **Setup tokens** |
| `tunnel-setup` Secret | CA created by setup, on Helm | The tool-call test passes | Delete it |
| New `ca.key` in its creation directory | Your own CA and key | The certificate is checked and the proxy restarted or reloaded | Move it to your secrets manager |

The fingerprint is recorded at the very start. With a setup-created CA it has a second use: you print the fingerprint again after setup and compare. An identical value means that nothing is revoked, and you recheck the procedure's conditions and restart from deleting the stored CA. A different value clears you to test once no old pod remains on Helm and every added Docker Compose host has the new server certificate.

With your own CA, the new one is added to the tunnel with an Owner before a server certificate is issued from it.

Revoking early is costly, since requests fail immediately on any install still using the revoked CA until an Owner adds it back or you replace it. If you obtained more than one setup token during the replacement, each is revoked unless it already was.